`anthropic::types::beta::agents` is the Rust SDK module that supplies the types for defining an agent in Claude Managed Agents (beta). It provides the create parameters, the agent toolset, the toolset's default config, the permission policy, and separate config types for the web fetch and web search tools. One `use` statement brings in all six:

```rust
use anthropic::types::beta::agents::{
    AgentCreateParams, BetaManagedAgentsAgentToolset20260401Params,
    BetaManagedAgentsAgentToolsetDefaultConfigParams, BetaManagedAgentsPermissionPolicy,
    BetaManagedAgentsWebFetchToolConfigParams, BetaManagedAgentsWebSearchToolConfigParams,
};
```